**Lab protocol: building an in-house coding evaluation modeled on Anthropic's**

This protocol follows the method of Anthropic's internal agentic-coding benchmark, so that a team's results for Claude API agents can be read beside the published ones. It covers single models and pairings in which an executor model does the task and consults an advisor model.

**Tasks and grading.** Anthropic's set holds 370 repository tasks, and the tests in each repository decide whether an attempt passes. Pick tasks that carry their own tests.

**Harness.** The API figures came from a plain API agent limited to 128,000 output tokens. Log whether any attempt reaches the limit. When Claude Sonnet 5.5 ran on September 24, 2026, none was cut off.

**Pricing.** Report cost per attempt at list prices, using the run's usage records. For each request in the agent loop, count the prior prompt as a cache read and the new tokens as a 5-minute cache write. Price advisor calls separately from their recorded tokens, because they use no cache.

**Advisor failures.** Fix the rule before running. Two failures appeared when a Claude Opus 5.5 executor consulted Claude Fable 5.1 on September 19 to 20, 2026. In 279 attempts the advisor was turned away under load, and those attempts were run again. Attempts in which a consult timed out were kept. The final score covered 1,845 attempts, after one task failed its setup check.

**Consultation counts.** Track requested and received consultations as two numbers. That pairing asked for 1.39 per attempt and got 1.35, while the August 2026 pairing (Claude Opus 5 with a pre-release Claude Fable 5.1) averaged about two. Each consultation is on the task's critical path, so the count also tells you how many additional frontier-model calls a task waits for: about one or two.